**I want to fan a job out to a hundred or so agents with the Claude Agent SDK. Should I just define lots of subagents and let Claude call them?**

At that scale, use dynamic workflows instead. Subagents, the separate agent instances your main agent spawns through the Agent tool, suit a few delegated tasks per turn. A run that coordinates dozens to hundreds of agents is what the `Workflow` tool is for. It takes the orchestration out of the conversation and puts it in a script, which the runtime executes outside the conversation context.

The `Workflow` tool is available in the TypeScript Agent SDK from v0.3.149 onward. Keep ordinary subagents for smaller jobs, such as running a style checker, a security scanner and a test-coverage agent side by side during a code review.